The `anthropic-user-profile-id` header carries the user profile ID on deployments of Claude in Microsoft Foundry that are hosted on Anthropic. Use it once the link exists between the organization holding your Foundry resource and the organization that creates your user profiles. Before that point, a request that includes the ID of a user profile from your Claude API organization returns a `400`.